An online retailer generates product guides overnight in an Amazon Bedrock batch inference job. The developer plans to collect the guides that were cut off, continue them in a second batch, and hold the conversation in a Message thread.

Neither part of that plan works on Amazon Bedrock, whether `bedrock-mantle` or `bedrock-runtime`. Resumable Messages, the beta feature (header `resumption-2026-10-08`) that continues a stopped Claude turn with a resumption token, doesn't reach batch inference jobs. A request in such a job gets no resumption token, and it can't send one either, so a token obtained elsewhere is no use in the second batch.

Message threads are also not available on Amazon Bedrock, with or without Resumable Messages. For guides that may need resuming, the retailer should send requests outside a batch job and design without Message threads.